After recovering from an early GKE upgrade, the operator of a data-cleaning service counts more storage volumes than sandboxes. The service runs self-hosted Claude Managed Agents, and its sandbox chart was just reinstalled to move from Agent Sandbox `v1alpha1` to `v1beta1`.

The extras come from timing. Owner references tie a volume to its sandbox, and a sandbox deleted before those references were updated to `v1beta1` leaves its volume behind. Find the leftovers by comparing two lists:

```bash
kubectl -n cma get pvc
kubectl -n cma get sandboxes
```

Look at the volumes named `workspace-<sandbox-name>`. A volume qualifies for deletion only when its sandbox is missing from the second list. Leave all the others in place. Check each name carefully, since the files on a deleted volume are gone permanently.